Before permitting a host for Claude Tag, check whether the requests in question already match a credential in one of your Bundles. If they do, leave them alone. An extra permit rule puts the credential at risk: most of the time it stays attached, even when it comes from a wider level, but certain channels, such as ones with channel-only access, can send the request without it. The rule to skip in this case is an allow entry, added with `POST /domains` in the beta Claude Tag API for Claude Enterprise organizations.